**A warning about people outside the group**

An office administrator is linking her directory's finance group to a seat tier for the first time. Before saving, she sees a message about members who aren't in the finance group at all, and she wonders why they are mentioned.

The message is the Admin Console's confirmation for adding a group mapping in Claude for Government. Release 2026.11.04.1 changed it to warn that members already on an Anthropic-managed seat tier who are not in a mapped group may be moved to a different seat tier when a group is first mapped to it. The confirmation also gives the group's size as "this group has N members".

Before confirming, she should look at who already sits on that Anthropic-managed tier and note which of them belong to no mapped group, because those people may be moved.